A logistics company is starting three projects with Claude in Amazon Bedrock on the `bedrock-mantle` endpoint: an always-on route summarizer, an internal tool used by staff who log in through the corporate identity provider, and an off-the-shelf workflow product that can only send a fixed header. The architect wants to know how each can prove its identity.

Three authentication paths are supported, to be chosen by security requirements:

1. **Bedrock service role.** This recommended path uses AWS-managed keys for the most secure, long-lived access, which suits the route summarizer.
2. **IAM assumed roles.** These give identity-federated access with sessions of at most 12 hours, matching the staff tool.
3. **Bearer tokens.** They allow calls without request signing, so they cover the workflow product. This path is the least preferred, because AWS recommends signing with temporary AWS credentials whenever possible.